On Friday evening a game studio's backend engineer closed his terminal with a vulnerability scan unfinished. On Monday he opens a fresh Claude Code session and asks for the scan to carry on.

The Claude Security plugin's recipe for `/claude-security continue the scan` cannot work from a fresh session. It needs two things from the scan's last `Workflow` call, the call that ran the scan: its `args` and its Run ID. Both have to be visible whole in the current conversation, either at the call or in the notice of its stop.

When Claude cannot see both whole, the recipe has it say that it cannot see the scan here, that only the session that ran the scan can continue it, and that this command reopens a closed session:

```
claude --resume
```

Claude then stops.